**Q: Default thresholds for flagging bill mismatches in ap-processor (Anthropic's small-business plugin)?**

The skill tells Claude to ask the owner once for tolerances, meaning how far a vendor bill may differ before being flagged, and to remember the answer. The defaults apply only when the owner has no policy:

- **Price variance:** flag above 2% or USD 25 per line, whichever is larger.
- **Quantity variance:** flag any overage at all.
- **Freight and fuel surcharges not on the purchase order (PO):** flag above USD 50.
- **Total variance:** flag above 1% of PO value.

An owner who has their own policy gets those numbers used instead.